**Keeping a customer's 8D separate from the internal one**

A plant's internal 8D problem-solving report and the version that goes to a customer are not the same document, and whatever changes between them has to be seen and approved rather than made quietly. That principle opens the guidance on customer-facing packs in Anthropic's Claude for Manufacturing plugin. The guidance belongs to the plugin's root-cause-capa skill and sits in a reference file named `redaction.md`, published in the GitHub repository anthropics/claude-plugins-official.